**If I revoke a CA on our Claude Enterprise MCP tunnel, is there a grace period before traffic stops?**

There is none. Once a CA (certificate authority) is revoked, requests fail immediately on every install that still uses it, and they keep failing until an Owner adds that CA again or you replace it. A tunnel holds two CAs at most, so this matters when claude.ai shows "Limit of 2 certificates reached" and you need a free slot. Revoke only a certificate that is unused, and do it together with the person who runs the tunnel stack.